**How a hook signals "stop"**

Whether a Claude Code hook can halt something depends on timing. A `PreToolUse` hook runs before the tool call, so it can block it, whereas a `PostToolUse` hook runs after the tool has finished and can't undo it. The signal in both cases is the same: exit code 2. Check the behavior for your specific event before relying on it, and remember that pairing exit 2 with `continue: false` may produce a different result than exit 2 alone.